In a Claude Enterprise organization where directory sync with group mappings assigns roles, mapping an identity provider group to Owner gives its users the built-in Owner role, which skips custom roles. If the goal is full Owner-level admin permissions with capabilities, connectors, and models still controlled by custom roles, the identity provider group should be mapped to "Custom" instead. The user also needs to be in a group assigned to a custom role that has the beta Owner access permission turned on.